An administrator at a Claude Enterprise organization, Kwame, hears from a paralegal that her cap went up by itself and she fears it will drop again. He wants to see whether the increase is temporary.

In the response of the Claude API's Approve Spend Limit Increase Request endpoint (beta), the read-only `auto_raise` field of `spend_limit` describes an automatic raise. When it is not `null`, it contains three fields:

```json
"auto_raise": {
  "expires_at": "2019-12-27T18:11:19.117Z",
  "reverts_to": {"amount": "50000", "type": "amount"},
  "spend_limit_increase_request_id": "spend_limit_increase_request_id"
}
```

Only a Claude Enterprise member's per-user limit can have such a raise, which is set when the member's increase request is approved automatically. Anthropic reverts the limit some time after `expires_at`. Setting a different amount before the revert ends the raise for good and turns `auto_raise` to `null`. Setting the same amount leaves the raise in place, and the limit still reverts.